**Why no surcharge appears on custom Claude Code rates**

If cost figures for a model show no fast-mode surcharge and no US-only-inference rate, an administrator-supplied rate row may be the reason. Claude Code takes such a row verbatim and layers neither of those on it. A flat scaling factor is different: when one is configured, Claude Code multiplies the row's rates by it, so a factor of 0.85 lowers them by 15%. The row sits under `overrides` and the factor is `multiplier`, both fields of `modelPricing`, a managed-only setting available from v2.1.242.